An end customer's requests on Claude Platform can keep going out with zero data retention (ZDR) after their user profile has been unmarked, because unmarking doesn't halt them. The required sequence therefore begins with your own traffic: cease sending that end customer's requests with ZDR. Afterward, with the `platform-efs-attestation-2026-11-05` beta, remove the eligibility mark, which is the `efs_edc_20261119` key in `policy_attestations`.